Two versions of a car-dealership assistant share code that slips a reminder into each turn and removes it on the next request. The one on Claude Sonnet 5.5 has never complained. The one on Claude Fable 5.2 returns 400 errors, even when it sends the check's header alone.

Removing the reminder is a history edit under preserved thinking, the Claude API check that each `thinking` block matches everything sent before it. When the behavior field (`drop_block` or `error`) is unset, a request can get no error at all: no dropped blocks and no 400. The quiet Claude Sonnet 5.5 version is therefore not proven clean.

The exception covers models where the check is enforced by default: the 5.6 models, Claude Fable 5.2, Claude Mythos 5.2 and, on the Claude API, Vertex and Foundry, Claude Mythos 5.1. On those, the header alone still gets the 400.